**Isn't "summarize this contract" enough of a prompt? Claude should know what matters in a legal document.**

That prompt leaves too much open. No document has a single correct summary, so the choice of what to keep depends on what you need. When no clear direction is given, it can be difficult for Claude to work out which details belong in the result.

You get the best results by deciding, before you build your legal summarization workflow, exactly which information the summary has to contain. For a sublease agreement, for example, you might name the parties involved, the property details, and the term and rent. A list like that gives Claude the direction a bare request lacks.